A real estate office has one agent on leave for a month and another who has used up her allowance writing listings. The broker proposes a fix: move the absent agent's unused capacity over to the busy one, or simply hand her the absent colleague's login.

Neither works on the Claude Team plan. Usage limits belong to each member and can't be transferred or shared between team members, so unused allowance stays with the agent who is away. Passing the login along is also out, because each seat is for one named individual.

The Team plan offers other ways to give the busy agent more room. The office can assign her a Premium seat, which has significantly more usage than a Standard seat, or enable usage credits so she can continue after reaching her included limits.